**Are the `document_ids` in the browser tool's upload call some ID format that Anthropic hands out? How are they different from `paths`?**

Your application defines what they mean. In Claude's browser use tool (`browser_toolset_20260801`), the optional `file_upload` member, disabled by default, offers two ways to name files, and the choice depends on what your executor (the code running the browser calls) can read.

- `paths` are file paths on the executor's filesystem. They suit deployments where the executor can read your application's files directly, the same condition under which you populate a download's `path`.
- `document_ids` identify files your application has staged for the browser. They suit deployments where the executor can't read those files directly.

A call can carry either or both. Scope the resolution of `document_ids` the way you scope `paths`: to files staged for this task.